**The cosign check on our new MCP tunnel release printed two `Verified` lines. Two out of three is probably fine to ship?**

Don't deploy it. A Claude Enterprise MCP tunnel release has three signed artifacts, the Helm chart, the `tunnel-gateway` image and the `tunnel-client` image, and all three must pass cosign verification. With fewer than three `Verified` lines, look up the fix in the "Verification fails" guidance and leave your files unchanged until the release passes. Once you count three lines, deploy by those same digests. Teams that use a private registry copy the verified release to it.